**Returning to one particular session**

Some applications built on the Claude Agent SDK need a chosen earlier conversation and not just the latest one, for example when each user has a separate session. Handing the saved session ID to a new `query()` call restores that conversation's context, so the reply builds on earlier work instead of starting fresh. The option that accepts the ID is `resume`, written inside `options` in TypeScript and as `ClaudeAgentOptions(resume=session_id, ...)` in Python.

```typescript
import { query } from "@anthropic-ai/claude-agent-sdk";

const sessionId = "..."; // session_id from an earlier result message

for await (const message of query({
  prompt: "Now implement the refactoring you suggested",
  options: {
    resume: sessionId,
    allowedTools: ["Read", "Edit", "Write", "Glob", "Grep"]
  }
})) {
  if (message.type === "result" && message.subtype === "success") {
    console.log(message.result);
  }
}
```